**Q: A coworker told me the CircleCI connector for Claude only exposes logs at the job level. True?**

Not quite. Logs are one of five job-level tools that the CircleCI connector lists:

```
get_job
get_job_logs
get_job_resource_usage
list_job_artifacts
list_job_tests
```

Alongside `get_job_logs`, there is `get_job` for the job itself, `get_job_resource_usage` for resource usage, `list_job_artifacts` for artifacts and `list_job_tests` for tests. These line up with capabilities the connector describes: pulling failure logs for a build, digging into a job's test results to find which tests failed and why, identifying underused resource classes, and listing the artifacts that builds produce.